**What does the response look like at the top level when I list service accounts with the Claude API? Is it a bare array?**

It's an object with two fields. A call to the List Service Accounts endpoint, `GET /v1/organizations/service_accounts`, returns:

- `data`, an array of ServiceAccount objects, one per service account on the current page.
- `next_page`, which is either a string or null. The string is an opaque cursor for the next page, and null means no results remain.

Your parser should read the accounts out of `data` and allow `next_page` to be null. To continue, send the cursor as the `page` query parameter. The endpoint requires an OAuth access token with the `org:admin` scope and does not accept Admin API keys.